**Passing `organization_id` to the plugins list gives me a 400 for some values and a 404 for others. What's the difference?**

On List Plugins (`GET /v1/organizations/plugins`) in the Claude API for Claude Enterprise, a 400 points to the format: the value is neither a UUID nor an `org_`-prefixed ID. A 404 comes back in three situations:

- The organization is not a child of the key's parent organization.
- The Plugins API is not available for that organization.
- The key may pass only its own organization's ID, and you named a different one.

That last restriction covers every key except a `read:org_audit` or `read:compliance_org_data` key created for all of a parent organization's linked organizations.